A feature marked as generally available on Amazon Bedrock may still be missing for Claude Fable 5.2 or Claude Mythos 5.2. The Bedrock-wide status describes the platform overall, while these models are reachable through a single endpoint that has gaps of its own. Automatic prompt caching is one case: Bedrock offers it in general, but it fails with a 400 error on that endpoint. The endpoint whose missing features decide the question for both models is `bedrock-runtime`.